Claude Models on Google Cloud (Anthropic managed) involves a new Anthropic organization tied to your Google Cloud project. Claude Models on Google Cloud (Google managed) has no Anthropic organization at all. The service that the Google managed offering needs enabled on the project is the Agent Platform API, identified as `aiplatform.googleapis.com`.